As a post-decision status, **Not eligible yet** on the Enterprise Frontier Safeguards (EFS, in beta) application page covers more than a declined application. Anthropic's Verification Portal also shows it when an approval has ended, so a company that was approved earlier can see it later. If the page says when the company can apply again, the company waits until then and clicks **Apply again**. Otherwise it clicks **Contact support**.